Sketching storage for a bakery's Claude-powered ordering assistant, a developer draws three separate Amazon S3 buckets: one for conversation logs, one for review paperwork and one for everything else Anthropic keeps. The Terraform setup for Enterprise Frontier Safeguards (EFS) on Claude Platform needs only one. A customer-held EFS bucket holds retained data, transcripts and review files together and separates them by folder:

- Transcripts: `transcripts/`
- Review files: `review-cases/`, `review-responses/`, `review-summaries/` and `review-notices/`
- Retained data: folders at the top of the bucket, such as `slab/`, `media/` and `slab-manifest/`

Retained data has a second location. Each grant and rule that covers it at the top of the bucket holds under `safeguards-data/` as well, so her diagram should show that folder too.